Stripping Claude's reasoning from saved replies seemed harmless to the developer of a home-renovation planner, since homeowners read only the final text and shorter history means fewer input tokens. The app runs on Claude Fable 5.2, where that shortcut is risky.

Claude Fable 5.2 has preserved thinking, like Claude Haiku 5.5, Claude Sonnet 5.5 and Claude Opus 5.5. On these models, dropping the thinking blocks from earlier assistant turns can fail the Claude API request or cost more output tokens. The planner should store each assistant turn whole and send it back exactly as received, thinking blocks included, while showing homeowners only the text.

To reduce a long history, the developer uses server-side compaction. It brings one exception: turns kept after a compaction's summary follow their own rules for when their thinking is sent back and when it is removed.